Tool results accumulate in the context of an agent that calls tools throughout an extended task, and they use up part of a finite context window. With Claude 4 models, the old results can be cleared automatically once the context becomes large. This is done through context editing, Claude's feature for managing context in long sessions, and the specific strategy is tool use clearing, identified as `clear_tool_uses_20250919`.